On a Mac that several people share, updates to the Claude app are best handled by the administrator rather than by the app itself. The recommended arrangement for Team and Enterprise administrators has two parts: new versions are delivered centrally from the organization's MDM (mobile device management) tool, and the auto-update behavior of Claude Desktop for macOS is turned off through enterprise policies.